# Troubleshooting unexpected rows in reports by claude.ai project and project tag

These entries cover Usage and Cost Analytics API reports grouped by project or by project tag, a label such as `cost_code` with a value such as `CC-4410`. The groupings are in beta for Claude Enterprise organizations with access to project tags.

**The project column holds strings like `claude_proj_01KGp4eZNug9ri4kE35RSppq`.** This is expected, since reports carry IDs only. Look up names in the Claude Enterprise Analytics API, reusing your Analytics API key. An ID beginning with `claude_proj_` goes to Get Chat Project Usage. One beginning with `chan_` belongs to the new projects experience and goes to Get Project Usage.

**One project appears in two rows.** Check whether it was upgraded to the new projects experience. Reports can list an upgraded project under two IDs, which can produce a row for each.

**A row with cost has `null` for its project.** Not all cost is assigned to a project. Examples are a share of every claude.ai Research run's cost, and most usage that predates reporting by project in your organization.

**A tagged project has a row with `null` for `cost_code`.** The tag may have been set after work began. Usage counts toward the value in place when it occurred, and tagging afterward doesn't reassign it. For future projects, apply the tag ahead of the first work.

**A cost code is charged for work that belongs to another team.** Projects and tags are self-reported. The person doing the work selects the project, and people choose the project's tags. Claude makes no check that the work matches either one, so the report shows the choices that people made.